**Q: I moved the Managed Agents TypeScript MCP server into its Docker image and now it exits complaining that the host isn't loopback. Is that because the image binds to 0.0.0.0?**

Yes. The Docker image for the anthropics/claude-quickstarts server (`managed-agents/mcp-server-typescript`) sets `HOST=0.0.0.0`, and with that setting and no `ALLOWED_HOSTS` the server stops with:

```
FATAL: HOST=… is not loopback, so ALLOWED_HOSTS is required
```

The same thing happens if you set `HOST=0.0.0.0` yourself outside Docker. `ALLOWED_HOSTS` names the `Host` header values that the HTTP server accepts; by default it accepts the loopback names. The fix is to name your public hostname in `ALLOWED_HOSTS`.